An `org:admin` token is the short-lived access token that manages a Claude Console organization while acting as a person or a service account. Among the places it works are the organization webhooks endpoints on Claude Platform. Those endpoints add one condition about workspaces: the token has to be scoped either to the default workspace or to no workspace at all. Holding the `org:admin` scope is therefore not the whole requirement, and the token's workspace scoping needs checking too.